**Auto mode with telemetry or feature flags off (Claude Code 2.1.319)**

Auto mode in Claude Code, Anthropic's agentic coding tool, changed in version 2.1.319 for setups where telemetry or feature flags are off, including setups behind LLM gateways. Calls that the server can't check are asked about or denied, and auto mode does not fall back to its built-in classifier for them. To keep using the built-in classifier, set this environment variable:

```bash
CLAUDE_CODE_AUTO_MODE_SERVER=0
```

Bedrock, Vertex and Foundry were unchanged.